**Q: The Fibery plugin for Claude comes in two parts, one for building and one for checking. Correct?**

A: Correct. Under "What's included," the Fibery plugin's listing in the Claude marketplace names two components: `fibery-architect` and `fibery-health`. The building part is `fibery-architect`, which designs and builds a ready-to-run Fibery Space for any process directly in the connected workspace, or changes one that the team already runs. The checking part is `fibery-health`, which examines the health of a Fibery workspace or Space, including how it is built. The pair lines up with the plugin's description, which says that it gets your way of working running in Fibery and also audits your workspace.